**Q: Which directory do the built-in tools start in for a Bedrock Managed Agents session, and can I change it?**

They start in `/mnt/workspace` unless you choose another place. The optional `working_directory` body parameter of the beta Create Session endpoint for Claude Managed Agents on Amazon Bedrock (`POST /anthropic/v1/sessions`) sets the sandbox path where the session's built-in tools start:

```json
"working_directory": "/mnt/workspace/project"
```

The value must be an absolute path of up to 1024 printable ASCII characters, with no ".." segment. Omitting the field, sending null and sending an empty string all select the `/mnt/workspace` default. In a session that has an `s3_mount` or `s3_object` resource, a `working_directory` that cannot be created is reported through a `session.error` event.